An IT administrator named Helga keeps an Admin API key in her password manager and uses it for organization chores. When she tries to switch on a workload identity federation rule for another workspace, the key gets her nowhere.

The reason is the credential type. The Claude API's Add Federation Rule Workspace endpoint, `POST /v1/organizations/federation_rules/{federation_rule_id}/workspaces`, does not accept Admin API keys. It needs an OAuth access token carrying the `org:admin` scope. There are two ways to get one. Helga can log in with the `ant` command line tool:

```bash
ant auth login --scope org:admin
```

The token can also come from a workload identity federation rule. Either way, she sends it in the `Authorization: Bearer` header of the request.